**How does Claude Cowork get at my Slack and Gmail? And do I have to work out every app I'll need ahead of time?**

You link an app to Claude Cowork by authenticating its MCP connector. Slack, Gmail, Drive, Asana and GitHub are among the connectors that Anthropic's Claude Cowork product guide names, and it notes that there are others. Its advice is to authenticate the ones you use most when you first open Claude Cowork. You don't need to predict everything in advance, because Claude Cowork also suggests a connector whenever a task implies one.